### First time building search over a document library with Claude. What approach do people normally use, and where does it break?

The usual method is retrieval-augmented generation (RAG), and that is the standard starting point for searching a collection with an LLM. A basic RAG setup might be insufficient in two scenarios: when the documents are large, and when precise information retrieval is crucial. If your library matches either one, look at summary indexed documents, an advanced RAG approach. With it, Claude first generates a concise summary of each document and then ranks those summaries by their relevance to the query.